A Claude Code session that freezes just as a turn finishes can be stuck on an expensive regex. That is the moment when Claude Code scans the turn's output for footer badge matches, and the scan runs on the main thread, so the interface waits for it. A quantifier nested inside another is the risk: `(a+)+$`, for example, can need exponential time against certain inputs. The expressions to check are the `pattern` values under `footerLinksRegexes` in user or managed settings, each of which should be linear, with no `+` or `*` nested.